**Finding older files from a long cloud or Remote Control session**

For a cloud or Remote Control session that has run long, Claude Code on the web added a way to look for older files on December 3, 2026: a button labelled Show earlier files. In that release, Claude Code 2.1.336, published artifacts also started appearing ahead of files. Both improvements were made to Outputs in Claude Code on the web.